**Design note: one agent, per-user MCP credentials**

Consider a Java application on Claude Managed Agents (beta, reached through `client.beta()` in the Anthropic Java SDK) in which several users each connect their own Slack account to the same agent. The question is where each user's token should go.

It does not go on the agent. An agent's MCP server declaration consists of a name and a URL, and authentication is supplied separately by a vault, a store of credentials for MCP server URLs that is attached to a session at creation. The agent definition is therefore the same for everyone:

```java
.addMcpServer(BetaManagedAgentsUrlMcpServerParams.builder()
    .name("slack")
    .url("https://mcp.slack.com/mcp")
    .build())
```

The design gives every user a vault. To record the link back to the application's user table, the vault's metadata carries that user's ID, with the value wrapped by `com.anthropic.core.JsonValue`:

```java
var vault = client.beta().vaults().create(VaultCreateParams.builder()
    .displayName("Alice")
    .metadata(VaultCreateParams.Metadata.builder()
        .putAdditionalProperty("external_user_id", JsonValue.from("usr_abc123"))
        .build())
    .build());
```

Inside the vault, the user's OAuth credential is described by `BetaManagedAgentsMcpOAuthCreateParams` and passed to `.auth(...)` on `CredentialCreateParams`. Its builder has four relevant setters: `mcpServerUrl`, `accessToken`, `expiresAt` and `refresh`. The design sets `mcpServerUrl` to `https://mcp.slack.com/mcp`, the URL that the agent declares, because a session's vaults hold the credentials for the agent's MCP server URLs.

When Alice starts a conversation, the application calls `.addVaultId(vault.id())` on `SessionCreateParams.builder()` with her vault. Another user's session references the same agent ID and attaches a different vault.